**Most of our data lives on-prem in SAP and Oracle, plus a few homegrown apps. Is there any way to get Claude Desktop talking to that?**

A desktop extension is built for this. It is an installable package that runs a Model Context Protocol (MCP) server locally on the user's machine and gives Claude Desktop access to internal systems. Desktop extensions can connect to on-premises systems like SAP and Oracle, and to custom applications such as your homegrown ones.

They can also query private databases and APIs, with no VPN configuration needed for the extension. It operates inside your corporate network boundaries with the user's existing authenticated context. If you build a custom extension for an in-house app, an organization owner can upload it to your organization.